**I'm new to the Conviso MCP Server and trying to figure out what I can actually pull out of the Conviso Platform with it. Is it just issues and projects, or does it go further?**

It goes well beyond those two. The Conviso MCP Server, which exposes the Conviso Platform to MCP clients, has read tools for companies, projects, issues, assets, tickets, requirements and applications. It can also read scan histories, SBOM/supply-chain components, AI-pentest artifacts and executions, and threat-model artifacts. For AI-pentest, both the artifacts and the executions are readable, while for threat modeling the read tools cover artifacts. The server has write tools too, separate from these read tools.